**Does my MCP App have to give up our branding?**

*Our marketing team heard that apps inside Claude have to look exactly like Claude, with no trace of our brand. They're not thrilled. Is that really the rule?*

No, there is room for your brand. An MCP App, an interactive interface shown in a Claude conversation, should feel native to its host environment while maintaining a consistent visual hierarchy and accessibility standards. Within that, it can express a brand through accent colors, custom controls, and content.

For color, the split is specific. Structural elements (backgrounds, text, borders, and icons) use host tokens, the style values that Claude provides. Your own brand colors can serve for accents and identity, while the core UI stays on the provided palette.